Quora Ads Optimizer - Automations.app is a plugin listed in the Claude marketplace and made by Automations.app. It gives Claude a set of skills for working with Quora Ads. According to its listing, those skills cover question, topic and keyword targeting, Promoted Answers, creative, bidding, conversion tracking, attribution, reporting and campaign optimization.